**Argument Validation pattern**

Argument Validation is a pattern from the advanced-workflows reference of the command-development skill in Anthropic's plugin-dev plugin. It checks a Claude Code slash command's first positional argument, `$1`, against a list of allowed values. In the deployment example the allowed environments are dev, staging and production. On a mismatch the command reports the invalid value, lists the valid options and exits.

```markdown
valid_envs="dev staging production"
if ! echo "$valid_envs" | grep -w "$1" > /dev/null; then
  ERROR: Invalid environment '$1'
  Valid options: dev, staging, production
  Exit.
fi

Environment validated. Proceeding...
```